"How do I write these instruction packs well, and how do I tell which ones are worth keeping?" asks the lead of a billing team whose subagent is being replaced by a skill, a set of instructions that the main agent loads on demand.

Her company is following the single agent loop kit (anthropics/single-agent-loop-kit on GitHub), whose steps hand this work to two Claude Code commands instead of rebuilding them. For drafting and auditing skills, the kit uses `/skill-creator`. It is installed with:

```
/plugin install skill-creator@claude-plugins-official
```

Her second question goes to `/skill-doctor`, which the kit uses for seeing what each skill costs and how often it is used.